**Q: My chats with Claude on Claude.ai are getting messy. Is there something built in that helps keep my work more organized?**

Yes. The feature to look at is Projects, which is part of Claude.ai. Projects can streamline the way you work with Claude, and the benefit is conversations that are more organized and more efficient. Since disorganized chats are exactly your complaint, Projects is the Claude.ai feature aimed at that need. To get started, Claude Academy has a 7-minute tutorial titled "Intro to Projects" that covers using Projects for this purpose.